**Verification applies even where nothing is marked**

Students and attorneys still have to check a statement that carries no confidence marker, because a missing marker signals only the skill's own confidence. A marker that is present deserves more trust than a marker's absence. The stated reason is ABA Formal Opinion 512, which is described as requiring verification either way. This guidance, including that reading of the opinion, comes from the README of the Claude for Law School Clinics plugin in Anthropic's claude-for-legal repository.